**The Model Context Protocol: definition and basic shape**

The Model Context Protocol, usually shortened to MCP, is an open-source standard for connecting AI applications to external systems. An AI application here means a product such as Claude or ChatGPT. An external system is something outside that application that holds information or does work the application needs.

MCP connects AI applications to three kinds of external systems:

1. **Data sources**, for example local files and databases.
2. **Tools**, for example search engines and calculators.
3. **Workflows**, for example specialized prompts.

Through these connections an application can access key information and perform tasks.

A hardware comparison helps fix the idea. USB-C gives electronic devices a standardized way to connect to one another. MCP plays the same part for AI software: it gives AI applications a standardized way to connect to external systems, which is why it can be thought of as a USB-C port for AI applications.

In a picture of the whole arrangement, MCP occupies the middle. One side holds the AI applications, which include chat interfaces, IDEs and code editors, and other AI applications. The opposite side holds the data sources and tools, which include data and file systems, development tools and productivity tools. Data flow is bidirectional on both sides: it moves both ways between the AI applications and the protocol, and both ways between the protocol and the data sources and tools.